Automatic state persistence, saga patterns and human-in-the-loop callbacks are the features listed for building multi-step applications on AWS that are resilient and long-running. Claude gets support for building applications of this kind from the AWS Lambda Durable Functions skill. That skill is included in AWS Serverless, a plugin available in the Claude plugin marketplace.